**`random_classifier`**

`random_classifier` is the first classifier in the Claude Cookbook guide "Classification with Claude" (May 19, 2024). This Python function accepts a ticket's text and returns a category picked at random from `labels`, the list of category names. It has two jobs: establishing a performance baseline and verifying that the guide's evaluation framework works correctly. Its score is a lower bound that any real classification approach should significantly outperform, and it helps quantify how much value context engineering adds.

```python
import random

def random_classifier(text):
    return random.choice(labels)
```